# Maintainer's checklist: skills, plugins and MCP servers in Claude Code

People who maintain extensions for Claude Code, Anthropic's agentic coding tool, can check their work against these changes from versions 2.1.186 and 2.1.193.

- [ ] **Key spelling in skill frontmatter.** A skill's `SKILL.md` file has YAML frontmatter and a body. Since 2.1.186, the frontmatter keys `display-name`, `default-enabled`, `fallback` and `metadata.*` are accepted in kebab-case, snake_case or camelCase.

- [ ] **Broken YAML.** Malformed frontmatter used to make a skill fail silently. From 2.1.186, Claude Code loads the skill body with empty metadata. A skill that loads can therefore still have a frontmatter error.

- [ ] **Renamed plugins.** A plugin marketplace can carry a `renames` map. As of 2.1.193, Claude Code follows these maps automatically and updates the user's settings to the plugin's new name.

- [ ] **Rejected MCP credentials.** For an MCP server that authenticates through `headersHelper`, version 2.1.193 re-runs the helper and reconnects automatically when a tool call returns 401 or 403.

- [ ] **Servers awaiting sign-in.** When MCP servers need authentication, users on 2.1.193 or later see a startup notice that points at `/mcp`.

The two skill items depend on version 2.1.186. The plugin rename, the `headersHelper` recovery and the startup notice all arrived together in 2.1.193.